Picking up nuances in a user's tone of voice and answering with appropriate emotional resonance, across a wide range of personalities, accents, and speaking styles, is the job of Hume AI's flagship voice-to-voice platform, called EVI. Claude is integrated with it, Anthropic's case study reports. In the view of Hume founder Alan Cowen, the platform's voice processing is complemented by the language capabilities and emotional intelligence that Claude brings.